A contractor writing a meeting bot in C++ keeps her Linux program alive with a simple loop that sleeps half a second at a time. The program asks to join, and then no event ever comes back.

The Zoom Video SDK for Linux internally uses Qt/GLib to dispatch events, the Zoom plugin's troubleshooting guide explains. With a `while (running) { sleep(500ms); }` loop, `onSessionJoin` and all other delegate callbacks never fire. The app must run a GLib main loop instead:

```cpp
#include <glib.h>

static GMainLoop* loop = nullptr;

gboolean timeout_callback(gpointer data) {
    return TRUE;
}

loop = g_main_loop_new(NULL, FALSE);
g_timeout_add(100, timeout_callback, loop);
g_main_loop_run(loop);

if (loop) g_main_loop_quit(loop);
```

`g_main_loop_new` creates the loop, `g_timeout_add` registers a callback that returns TRUE, `g_main_loop_run` runs the loop, and `g_main_loop_quit` stops it.